**`sshClientPath` as a stopgap for a missing `ssh-keygen.exe`**

`sshClientPath` names an SSH program for Claude Desktop. On a Windows device missing `ssh-keygen.exe`, until Win32-OpenSSH can be installed, set it to the absolute path of an `ssh.exe` that has `ssh-keygen.exe` beside it, such as the one in Git for Windows. Then quit and reopen the app. Use this only on devices with one user, not on shared ones. SSH connections fail on any device where the path doesn't exist. With `sshTransport` set to `system-openssh`, that `ssh.exe` also carries the connection and must meet the conditions for the Git for Windows client.